**Where 20 images fit and where only 5 did**

Someone who wanted Claude to look at 12 images at once in mid-2024 had to choose the access route by its limit. Five images per turn was the ceiling in the claude.ai interface, so 12 would not fit there. Twenty images per request was the ceiling of the Claude API, which could take them all in one call. Both numbers were reported in the Claude Cookbook RAG guide's evaluation of July 2, 2024, which was written against Claude 3-era documentation.